Does the eval actually run, and what does its output look like? A single trial run answers both questions, and a recent results file can serve as the alternative when one is available. A related check precedes building anything: the repository of the Claude-powered app may already hold a runner or wrapper that stores each case's transcript, `model`, `usage` and grade. Both checks belong to the opening step of `/claude-api hillclimb`, ahead of the loop that improves the app against its eval.